Safety Cases requests in the Claude Compliance API depend on when the Console Admin API key (`sk-ant-admin01-...`) was created. The key has to be created while the Safety Cases API is available to the organization, and an earlier key receives a 403 error. The fix is to create a new Console Admin API key once that API is available, then request Safety Cases with it.